**An oversized form definition and a missing button**

Gwen's parts-ordering MCP App lists thousands of part numbers inside one action's input definition. Testers notice that the permission prompt in Claude lacks **Always allow** for that action.

The action is an app tool, registered in the view (the app's rendered UI), and its input schema has two size limits: up to 64 KiB as JSON, and nesting up to 32 levels. When a schema exceeds either one, Claude receives an empty object schema for that tool, without the inputs she defined, and the user doesn't see **Always allow** in the approval prompt.

Gwen replaces the long list with a plain string input, written with zod for `app.registerTool` in the MCP Apps SDK for TypeScript:

```ts
inputSchema: z.object({ part: z.string().describe("The part number to order") })
```

App tools aren't available in every organization or conversation.